Forty test prompts went to the subtitle-translation workspace, and the encryption key's audit log shows only a handful of entries from Anthropic. The film distributor's developer suspects that the key isn't working and plans a dashboard matching each request to a log line.

That dashboard would never balance. When a customer-managed key, one created in the company's own key management service, is attached to an Enterprise Frontier Safeguards workspace (EFS, in beta on Claude Platform), the key's audit log shows calls from Anthropic once the key takes effect, but not one call for each request. On a workspace that already serves traffic, taking effect can need up to a day after saving.

The log is useful for checking who calls. Every call from outside her team should come from the identity named on the setup page for her key's service.